Each answer that a Claude-made Home Screen widget requests from Claude counts toward your plan's usage limits. Once the limit is passed, the widget depends on usage credits, and if there are none to draw on, a widget that asks Claude shows "Usage limit reached." This behavior belongs to custom widgets in the Claude app for iPhone and iPad, which are in beta for people on Pro, Max, and Ultra plans.